**Planning a move from Claude Opus 5.5 to 5.6 on Bedrock, and I keep seeing "Covered Model." Does that affect the upgrade?**

It can. Claude Opus 5.6 is a Covered Model, and on Amazon Bedrock that category requires 30-day data retention unless your account qualifies to use the model with zero data retention.

If 30-day retention is acceptable to you, make sure retention is turned on before you switch to `global.anthropic.claude-opus-5-6` or `us.anthropic.claude-opus-5-6`. If you need zero data retention, ask your account team whether you qualify, and leave your workload on Claude Opus 5.5 in the meantime. Move to Claude Opus 5.6 only after your AWS or Anthropic account team has confirmed the account.